# Mentor's Review: Learning to Program with Claude

A mentor reviewed how a junior colleague used Claude, Anthropic's AI assistant, during a week of learning to program. These are her notes.

**What went well.** You brought Claude broken code and unfamiliar code, not only requests for new code. Writing, debugging and explaining code across multiple programming languages are all within its range, and coding is one of Claude's greatest strengths.

**First change: ask for guidance when the goal is learning.** Your prompt read, "Fix this loop." That asks for a fix, which does little for your own debugging skill. You can ask Claude to guide your reasoning process instead of providing answers, which helps develop critical thinking skills. A better prompt: "Don't give me the fix. Ask me questions that help me find the bug myself."

**Second change: say how you learn.** Claude can adapt to your learning style and pace. Tell it when you want an example before the theory, or when it should slow down and take one concept at a time.

**Third change: match the tool to the job.** You copied suggestions out of a conversation and pasted them into several files by hand. Claude Code, an agentic coding tool, acts on the files itself: it can directly edit them, run commands and create commits. Developers are its intended audience, yet it can be used for all kinds of file manipulation on a desktop, so it would also have suited the folder of notes that you reorganized manually.